After a chat ends, a survey can ask the customer how satisfied they were with the Claude chatbot, and Anthropic suggests aiming for at least 4 on a 5-point scale. That result is the customer satisfaction score, or CSAT. A team can also time how long the chatbot needs, on average, to resolve an inquiry and compare it with human agents, generally hoping to come in lower. Issue complexity makes this duration vary widely. It is called average handle time, or AHT.